**Claude set an environment variable through my bash tool, and a later step in the code execution tool acted as if it didn't exist. Is that a bug?**

It is expected. A Claude API request that includes both tools gives Claude two separate execution environments. The bash tool (`bash_20250124`) is a client tool, so its commands run in a local bash session that your application owns. The code execution tool runs in Anthropic's sandboxed container. State is not shared between them, which means a variable exported or a file created in your bash session is absent from the container, and the reverse holds too. The way to handle the split is through prompting: tell Claude how to distinguish the two environments, so that steps which depend on each other go to the same one.